**My understanding is that the `code-quality` example's validation hook lints every file I've edited, staged or not. Correct?**

Not quite. In the example `code-quality` plugin from Anthropic's plugin-dev plugin-structure skill, `validate-commit.sh` builds its list with `git diff --name-only --cached`, which covers staged files only. It then filters by extension, keeping just `.js`, `.ts` and `.py` files. Unstaged edits and other file types go unchecked. If the list is empty, the script reports a pass and exits 0:

```bash
CHANGED_FILES=$(git diff --name-only --cached | grep -E '\.(js|ts|py)$' || true)

if [[ -z "$CHANGED_FILES" ]]; then
  echo '{"systemMessage": "No code files changed. Validation passed."}'
  exit 0
fi
```